An IT lead at a small nonprofit is writing a one-page guide for colleagues who will ask Claude about state and county health figures, and he wants the exact list of functions the add-on brings with it. The add-on is PopHIVE, the plugin that provides harmonized US public health surveillance data from the Yale School of Public Health. Its listing in the Claude marketplace names seven tools:

```
get_overview
get_current_status
get_trend
get_map
compare
get_coverage
get_data
```

Six of the names begin with `get_`, and `compare` is the one exception. He copies all seven into the guide exactly as written, so that colleagues can match the names against the PopHIVE listing at claude.com/marketplace/plugins/pophive.